**Q: I gather Harvey was pretty happy with Anthropic as a partner during the Claude rollout. Did they really say so?**

Yes. Niko Grupen, Head of Applied AI at the legal AI company Harvey, is quoted in Anthropic's case study on the company: "Working with the Anthropic team has been a real delight. We've had support from day one—from leadership all the way to the implementation team." He described Harvey as "a company that moves at the speed of light" and said that having "a partner that's in the trenches with us goes a long way." The case study names Anthropic's support, alongside Harvey's technical capabilities, as a factor behind Harvey integrating Claude in under a month.